Generic templates for supervisor briefings, occasional hand-run compliance checks and hours of daily video review were the old pattern on the sites described in Anthropic's case study. In their place came briefings drawn from incidents seen just hours before, compliance analysis that runs continuously and takes policy into account, and an AI-generated risk briefing waiting for safety managers each morning. The case study lists these as results that Presien achieved with Claude.